An auction house's appraisal assistant researches comparable sales on the web and also calls the house's own catalog function. Its developer assumed that each HTTP request got a fresh allowance of four lookups, but the allowance was already half spent after the catalog reply went back.

The `max_uses` parameter on Claude's web search tool counts per turn, and in the Messages API a turn can span several requests. A request continues the turn when it resumes after `pause_turn`, or when its last message consists only of `tool_result` blocks, like the catalog reply. Searches from earlier requests in that turn still count.

Earlier searches are exempt if Claude ran them from code execution through dynamic filtering, which filters results with code on `web_search_20260209` and later. Also, with Resumable Messages (beta), resuming by resumption token applies the limit per request. For direct searches, size `max_uses` for the whole turn.